The `/pre-meeting` skill in Anthropic's Claude for Financial Advisors plugin gives Claude this wording for asking to save a portfolio to the analytics platform: *"Nothing is saved for [household] in your [platform] library, so to run its risk and stress-test analytics I need to save these holdings there as "[name]", and I can't delete it afterwards — OK to save it, or should I leave the analytics out?"* The request covers what, where, under what name, why, that the save stays, and both answers. It is kept short enough to answer at a glance, and announcing a coming save does not count as asking.